A museum audio-guide team uploads exhibit notes for Claude to read. Some uploads are permanent and others lapse after a touring show. Their admin page labels each upload, but older code that sends the beta header `files-api-2025-04-14` gets no expiry field back for the permanent ones.

This is how the Claude Files API behaves under that header: such requests get `expires_at`, the file's expiry time, only when an expiry is set. The Files API is out of beta, and the fix is to use `client.files` with no beta header, which needs Anthropic Python SDK 0.124.0 or later. There, `expires_at` is `None` for a file with no expiry.

```python
import anthropic
from pathlib import Path

client = anthropic.Anthropic()
notes = client.files.upload(file=Path("gallery.pdf"))
if notes.expires_at is None:
    print("No expiry")
```

One check against `None` then separates permanent notes from temporary ones.